# Decision guide: problems and changes when rendering differentiated lessons to Word

This guide covers the Word path of `k12-lesson-differentiation`, a skill in Anthropic's `anthropics/k12-teacher-skills` repository that adapts lessons into tiers. On that path, Claude builds four Word documents from a file named `differentiation.json` by running:

```bash
bash scripts/render_all.sh differentiation.json "$OUTPUT_DIR"
```

**Is a file absent or suspiciously small?** After each render, Claude lists `$OUTPUT_DIR` to check that every document has its `.docx` and its `.html`. If either is missing or tiny, the remedy is to rerun the script.

**Did the script report an error?** The cause is almost always malformed JSON. Claude repairs `differentiation.json` and runs the command again.

**Would reading the renderer help?** The skill rules this out. Claude must not open, cat, head or grep the renderer scripts, meaning everything in `scripts/`, since the Word-path instructions already specify their behavior fully.

**Has file generation failed entirely?** Claude says so clearly. It does not silently switch to delivering the material in chat alone.

**Does a document need revising?** The change goes into `differentiation.json`, and Claude reruns the same command. Every document re-renders, and the skill describes this as instant. A generated document is never edited directly.